**Q: I expected an MCP server's questions to arrive as an array. What does `InputRequests` really look like, and who chooses the names in it?**

It is a map, not an array. In the Multi Round-Trip Requests pattern of the 2026-07-28 Model Context Protocol specification, an `InputRequests` object holds the requests a server makes of the client. The server assigns the keys, which are string identifiers. Each value is a request object, such as an `ElicitRequest`, a `CreateMessageRequest` or a `ListRootsRequest`. Here the server chose the key `github_login`, and the value gives a `method` and its `params`:

```json
{
  "github_login": {
    "method": "elicitation/create",
    "params": {
      "mode": "form",
      "message": "Please provide your GitHub username",
      "requestedSchema": {
        "type": "object",
        "properties": {
          "name": { "type": "string" }
        },
        "required": ["name"]
      }
    }
  }
}
```